The `controls` array of the Compliance API's Security posture response is not the full list that the Security posture page counts. Some controls are left out and are not named anywhere in the response, so both the passed number and the total can be lower than the page's. Never count an omitted control as Passed. Comparing `id` values against the organization's earlier responses exposes a control that was once listed and is now missing, but it cannot expose one that no response has ever listed.